**`ALL_PROXY`, `NO_PROXY` and other proxy variables inside sessions**

`ALL_PROXY` is removed from each session's environment when the Claude Code self-hosted runner has `--proxy-authorization-command` or `--proxy-authorization-file` set (v2.1.238 or later). Any spelling of `HTTPS_PROXY` or `HTTP_PROXY` that you didn't set is removed too, and `NO_PROXY` is pinned to the runner's own value. A session reaches your egress proxy only through the runner's listener, the forward proxy on `127.0.0.1` that adds the `Proxy-Authorization` header. Self-hosted environments are in public beta on Team and Enterprise plans.